**An invitation that won't go through**

Declan looks after tooling for a software team whose Claude Console organization is provisioned from OneLogin with SCIM. After an email mismatch was fixed and the wrong-email seats were removed, he tries to bring his developers back in. The attempt fails with "Invite domain not allowed".

This error, seen when re-adding people to a Claude organization, means that the organization's domain may not be verified in Claude. The remedy is to contact Anthropic Support. Declan includes the organization's domain, the affected person's email, and screenshots of his OneLogin attribute mappings, the settings that decide which profile field is sent as email for SCIM provisioning and for SAML single sign-on. Admins on Enterprise plans using SCIM provisioning can meet the same error when they re-invite people after a OneLogin mismatch cleanup, and they take the same route.